A sales manager named Tomás has a client meeting tomorrow. The details he needs are scattered: some in email threads, some in past calendar entries, some in shared documents, and the rest on public websites. He would like one answer that pulls them together and shows where each point came from.

According to the page for Anthropic's Claude for Work webinar on Research and the Google Workspace integration, Claude can search across a user's Google mail, calendar, documents and the web. The Google Workspace integration supplies the connection to mail, calendar and documents, and Research runs searches over that connected data and the web. Anthropic's page says the result is "comprehensive, well-cited answers." For Tomás, the citations are the part that lets him trace a claim back to where it came from before he repeats it to the client.